**Q: What exactly happens when I run `/commit-push-pr`?**

That command, from Anthropic's Commit Commands Plugin for Claude Code, takes changes from your working copy to an open pull request (PR) in one step.

```bash
/commit-push-pr
```

It proceeds in this order:

1. If you are currently on main, it creates a new branch.
2. It stages and commits the changes with an appropriate message.
3. It pushes the branch to origin.
4. It creates the pull request using `gh pr create`, a GitHub CLI command.
5. It provides the PR URL.

The branch creation in the first step is conditional: it applies when you start from main. The URL at the end lets you open the pull request and review it.